**SDK cleanup goes after leave/end handling on macOS, right? Zoom Meeting SDK.**

Right. The Zoom plugin's macOS Lifecycle Workflow reference, in Anthropic's knowledge-work-plugins repository, closes its six-step core sequence in that order. Step 5 is leave/end handling, which covers the app leaving a meeting or the meeting being ended. Step 6, the final one, is SDK cleanup and process teardown.

The two are listed as separate steps, with the meeting exit handled first and the SDK cleaned up afterward. Nothing follows step 6 in the sequence, which opens with app startup and SDK initialization as step 1.